Before a listener in Anthropic's Email Agent Demo sends a high-priority alert with `context.notify(..., { priority: "high" })` or stars a message with `context.starEmail(email.messageId)`, two checks come first. An identity or sender test such as `if (!email.from.includes("example@email.com")) return;` drops emails that do not match, and the AI method `context.callAgent()` classifies those that remain. Filter, classify, then act is the three-step order of the handler template in the listener-creator skill.